**Q: All dates in our output must be ISO 8601. My Claude Managed Agents agent spins up lots of workers through dynamic workflows. Can I get the rule passed along verbatim, and verify it?**

Yes to both. In Claude Managed Agents (beta), the workflow writes the prompts for its agents, so tell the agent in its system prompt to relay the rule exactly:

```text
Write all dates in ISO 8601. State this to every agent word for word.
```

Apply it with `agents.update()`; new sessions that pin no version use the change. After a run, ask the agent to print its workflow (a paid turn, and the agent's own copy rather than a record), then search that text for the rule's words, such as "ISO 8601", to confirm it was passed on.